**Q: I hate being nagged by software. Am I right that the business pulse only asks once about setting up a recurring schedule?**

Yes, that is what the skill instructs. The business-pulse skill in Anthropic's Small Business plugin has two scheduled presets, a forward-looking Monday pulse and a Friday recap, and it limits how Claude may suggest a schedule. The instruction reads: "Offer a cadence once, after a pulse the owner found useful. Don't ask twice." That sets both a timing condition and a limit. The offer is supposed to come only after the owner has found a pulse useful, and once it has been made, Claude is told not to repeat it.